A design-feedback tool built on the Claude API stores a display handle, a company name and an email address for each agency that subscribes. While mapping these columns to Anthropic's record for each customer, the developer can't decide what counts as a name and finds nowhere to put the email.

That record is a user profile, which attributes API traffic to one end customer. Its optional `name` field takes the real-world name. A handle such as "pixelcrew" is the wrong value, and for a company the right one is the legal name, if known. When a name can't be shared, `name` stays out of the request and `external_user_details.name_hash` goes in its place.

No field holds an email address. The developer sends `external_user_details.email_hash` for that. Both hashes are computed in the developer's own code, with a function of the developer's choice.